**Two of our services call Claude with `AnthropicBedrock`, pinned to different SDK versions. Will user profile attribution behave the same in both?**

Not necessarily, because the version matters. `AnthropicBedrock` is the SDK client for Claude on Amazon Bedrock (`bedrock-runtime`). Its latest version takes the user profile ID the same way the `bedrock-mantle` client does: you pass the ID, and the client puts it in the request body. An earlier version leaves the request unattributed to an end customer unless you add the ID yourself.

For a service on an earlier version, you can either upgrade or add the ID yourself. Don't upgrade blindly: first check which models need an earlier SDK version, and whether that service calls one of them.